**Q: I assumed everything listed in Claude's integrations catalog has gone through verification. Is that right?**

Not quite. The catalog you mean is the Connectors directory, where you browse connectors, the integrations that link Claude to outside services such as Gmail. It holds two kinds of entries: verified integrations and community integrations. Both are there to browse, so appearing in the directory doesn't by itself tell you that an integration belongs to the verified group.

You can open the directory in claude.ai at https://claude.ai/customize/connectors and look through both the verified and the community integrations there.